A developer who has downloaded the results of a finished Claude batch does not have to wait out the retention period of up to 29 days before the batch is removed. Once processing is over, deletion can be requested whenever it is convenient. The Message Batches API provides the following endpoint for it, with the batch's ID filled into the path:

```
DELETE /v1/messages/batches/{batch_id}
```